Reading a toggle called **API / Terraform read-only mode** in claude.ai, the owner of a podcast network's Claude organization hesitates. Her team's Terraform runs manage Claude in Slack, and the name suggests that switching it on would make Terraform unable to write anything.

The label points the wrong way. This setting is Claude Tag read-only mode, and it limits people who make manual changes in claude.ai and Slack. It does not limit the Claude Tag API or Terraform. Once it is on, most hand edits are refused, even from an owner, while every API endpoint responds just as it did before.

So she can turn it on, on the **Advanced** tab of Claude Tag's **Slack** page, without breaking her team's runs. The Claude Tag API is a beta feature for Claude Enterprise organizations only.